Pinning `sub` in an Anthropic federation rule guards against a recreated Google service account. The `sub` claim is the account's numeric unique ID, and Google does not reuse it. If someone deletes `inference-worker@my-project.iam.gserviceaccount.com` and later makes a new account at that same address, the newcomer's token carries the old `email` but a different `sub`. A Workload Identity Federation rule for the Claude API that requires both claims therefore does not match the replacement account.